**We wrote a really handy release-notes skill and committed it under `.claude/skills/` in one of our GitHub repos. I assumed Claude Tag would offer it in all of our channels now, but a colleague says it wasn't there. What's going on?**

Your colleague's session most likely didn't have that repository in it. In Claude Tag, skills that live in a repository's `.claude/skills/` folder apply only in sessions that have the repository. They load on the turn after Claude clones it, and a session starts with no repositories checked out, so a thread that never brings in the repository never gets the skill.

If you want the skill in every channel under a scope, add it through a skills repository instead of relying on the copy in a project's folder.